Marta, a QA tester at a fitness startup, received a new build of the company's Windows coaching app. It had compiled cleanly for the developer, but running it produced a "DLL not found" error. The app is built on the Zoom Video SDK for Windows.

The troubleshooting guide in the partner-built Zoom plugin (anthropics/knowledge-work-plugins) classes this as a runtime issue and gives the cause: the SDK's DLLs are not in the executable's directory. The fix is to copy all DLLs from `SDK\bin\` to the output directory. So that nobody has to do the copying by hand, the developer can add the guide's post-build event, a command that runs after the build:

```cmd
xcopy /Y /D "$(SolutionDir)SDK\bin\*.*" "$(OutDir)"
```

This command copies the contents of the solution's `SDK\bin\` folder into `$(OutDir)`, which is the output directory.